`requires_action` is a stop reason on the `session.status_idle` event of Claude Managed Agents. It means that the session is waiting on the client. A PHP loop over the beta event stream must therefore keep streaming when it sees this value, and should break on an idle event only if `$event->stopReason->type` is something else.

```php
// requires_action: waiting on you, keep streaming
if ($event->type === 'session.status_idle' && $event->stopReason->type !== 'requires_action') {
    break;
}
```